**Comparing before and after in an auto-connect settings change**

Seeing what an edit altered in an MCP server's enterprise managed authorization (auto-connect) takes only one record from the Claude Compliance API (`GET /v1/compliance/activities`). On `mcp_server_managed_auth_updated`, unprefixed fields give the resulting state and turn null if the server is left without managed authorization settings. The earlier state is null for a server that had none, so a newly added server always shows null there. That earlier state sits in six fields: `previous_allowed_scopes`, `previous_authorization_server_issuer`, `previous_built_in_roles_included`, `previous_individual_auth_enabled`, `previous_managed_auth_enabled` and `previous_partner_tenant_id`.